An account manager between two client calls asks for "the notes on the renewal" and has no time for a back-and-forth about wording. He might mean the meeting notes or the written recap, but both concern the same deal.

In the enterprise-search plugin from the anthropics/knowledge-work-plugins repository, the search-strategy skill names two cases in which Claude should not ask for clarification. The first is when the query is clear enough to produce useful results. The second is when the ambiguity is minor and can be resolved by returning results from multiple interpretations. His request fits the second case, so the skill directs Claude to return results for both readings. Clarifying questions are reserved for genuinely distinct interpretations with very different results, or for ambiguity that significantly affects which sources get searched.